An organization may not want Claude Desktop to run Claude Code directly on users' computers, or to reach those computers by connecting over SSH back to them. For users signed in with a Claude account, one setting covers both: it turns off local sessions, and Desktop then rejects an SSH connection that points back at the user's machine. The setting needs Claude Desktop v1.37937.0 or later, takes the JSON Boolean `true` as its value, and belongs in Claude Code's managed settings on every user's computer. Its name is `disableDesktopLocalSessions`.